**My app on Claude Sonnet 5 shows the advisor's guidance in a debug panel. Which advisor keeps that readable after I move to Claude Opus 5.6?**

None of the supported ones does. With the advisor tool (beta) on Claude Opus 5.6, every supported advisor returns its advice encrypted. Your debug panel reads the advice text, so that code needs updating as part of the migration. The same applies to code coming from Claude Opus 4.8, 4.7 or 4.6.

Keeping an unsupported advisor isn't a way around it. For Claude Opus 5.6 requests, the API rejects Sonnet models, Haiku models and Opus models before Claude Opus 5 as advisors, and naming one can return a 400 error.